The Klaviyo plugin, according to its Claude marketplace listing, takes four kinds of requests: performance summaries, content and copy, optimization opportunities, and profile insights. The listing also makes a claim about the answers, in these words: "AI responds with the full context of your Klaviyo data." A user asks in chat, and the reply draws on that user's own Klaviyo data.